A top-level `cache_control` caches each turn of a message thread when it is sent on every request. Message threads, a beta Messages API feature (header `message-threads-2026-08-12`), store the conversation on the server but cache nothing automatically. The top-level `cache_control` is a fixed field, one that has to stay the same across the thread's requests. For each request, the API applies it to the last cacheable block of that request's `messages`.